**Computer use toolset on the Claude API: can `cache_control` go in one member's `configs` entry?**

It isn't accepted there. For both the computer use toolset and the browser use toolset, the prompt caching marker `cache_control: {"type": "ephemeral"}` belongs on the toolset entry itself, and the breakpoint then lands after the toolset's definition. The members of these toolsets load together as one definition, which is why a member's `configs` entry can't carry a breakpoint. If you have also used `mcp_toolset`, the placement will be familiar: in all three cases you mark the toolset entry in the `tools` array and leave the individual members alone.